**Who provides the browser that Claude drives?**

You do, and the same goes for the desktop, the driver that operates either one, and the URL policy that vets `navigate` calls. Begin by looking for a provider's driver among the partner integrations; writing a driver yourself is the advanced route when none fits. Anthropic's part is the beta browser and computer toolsets in the Python and TypeScript SDKs, which run the checks you configure, send passing calls to your driver and build each `tool_result`.